**What's the difference between `accepted_risk` and `control_failed` on a security control attestation? They both sound like we didn't pass.**

They record different statements by the administrator. In the Compliance API's `org_security_control_attestation_updated` activity, `status` and `previous_status` share the same four values:

- `completed`: an administrator attested that the organization meets the control.
- `control_failed`: an administrator attested that the organization doesn't meet it.
- `accepted_risk`: an administrator attested that the organization accepts the risk of not meeting it.
- `unspecified`, the remaining enum value.

So `control_failed` states that the control isn't met, while `accepted_risk` states that the organization accepts the risk that comes with not meeting it.